A charity's donor table gains a new row whenever someone changes an address, so Samir finds three or four entries for the same person. For a mailing, he needs only the newest entry for each donor.

The deduplication pattern in the `sql-queries` skill of Anthropic's data plugin keeps the most recent record per key. It numbers the rows in a CTE, a named step under `WITH`, called `ranked`, and then filters on that number:

```sql
-- Keep the most recent record per key
WITH ranked AS (
    SELECT
        *,
        ROW_NUMBER() OVER (
            PARTITION BY entity_id
            ORDER BY updated_at DESC
        ) as rn
    FROM source_table
)
SELECT * FROM ranked WHERE rn = 1;
```

`PARTITION BY entity_id` restarts the numbering for each key, which in Samir's case is the donor. `ORDER BY updated_at DESC` gives the latest update the number 1, so `WHERE rn = 1` returns one row per donor.